Allow and deny rules for the Claude for Office add-in can be set for an individual user by returning them from the bootstrap endpoint, the HTTPS service that hands the add-in per-user configuration. Two details matter when doing this. The statements go in an actual JSON array, not in a string. They also take the place of the manifest's statements for that user, so every org-wide statement has to be written into the per-user array again. The key that carries them is `access_policies`, the same name the manifest uses.